**Why an example MCP server exits right after launch**

An OAuth-protected Model Context Protocol (MCP) example server in TypeScript or Python (protocol version 2026-07-28) that quits on launch may be unable to reach its authorization server, because both fetch that server's metadata from `METADATA_URL` at startup. In TypeScript, the message `Metadata request failed:` followed by a status code means the request came back unsuccessful. The message `Unexpected issuer:` means the `issuer` in the metadata doesn't equal `ISSUER`, which this check enforces:

```typescript
if (oauthMetadata.issuer !== ISSUER) {
  throw new Error(`Unexpected issuer: ${oauthMetadata.issuer}`);
}
```